**Q: I'm new to the claude-agent-sdk-python release tooling. If the pinned CLI version file is broken, when is the wheel build supposed to notice?**

Before it launches any subprocess. In claude-agent-sdk-python, `build_wheel.py --skip-sdist` first reads the pinned CLI version from `_cli_version.py` and then chains into `download_cli.py`. The repo's `verify` skill suggests damaging that file inside a sandbox copy in four ways: rewrite the value to a moving tag, use single quotes, fill it with garbage, or delete the file. In each of those cases, the skill says, the build must fail before any subprocess is spawned. For reference, the valid pin that the skill's sandbox starts from looks like this:

```python
__cli_version__ = "2.1.208"
```